During a busy week, a support analyst named Ingrid sees two kinds of complaint pile up: reports that take ages to load, and exported files with rows absent. She wants to know whether they share a label, and which neighboring labels exist.

They fall into different categories in the taxonomy of the ticket-triage skill, which belongs to Anthropic's customer-support plugin in anthropics/knowledge-work-plugins.

**Performance** covers speed, reliability or availability issues, with signal words such as slow, timeout, latency, down and degraded. The slow reports belong here.

**Data** covers data quality, migration and import/export issues, with signal words such as missing data, incorrect data and duplicates. The incomplete exports belong here.

**Security** is a separate category for security concerns, data access or compliance questions. Its signal words include data breach, unauthorized, GDPR, SOC 2 and vulnerability, so a message that mentions data is not always a Data ticket.